To let an agent on your own Claude Managed Agents server use the `pptx` skill, fetch its source from https://github.com/anthropics/skills and upload it as a custom skill. The same route works for `docx`, `pdf`, and `xlsx`. The upload is necessary because these four are prebuilt skills of the hosted service, and a self-hosted Claude Managed Agents server refuses any agent that names the prebuilt version.